The `model.speed` setting of a Claude Managed Agents agent affects how its sessions are priced. When `model.speed` is set to `"fast"`, fast mode premium pricing applies to the sessions that run the agent. Fast mode is one of the pricing rules that carry into Managed Agents, along with prompt caching multipliers, the web search fee and the data residency multiplier. On Amazon Bedrock, sessions are billed by AWS, and Anthropic's Managed Agents rates aren't used.